`claude-haiku-4-5-20251001`, the model ID for Claude Haiku 4.5, takes all three current code execution tool types in the Claude API, but the newer two bring it nothing extra. With `code_execution_20260120` or `code_execution_20260521`, it behaves as it would with `code_execution_20250825`, offering Bash commands and file operations. The model lacks programmatic tool calling, the feature that lets sandboxed code call the request's other tools, and REPL state persistence depends on that feature.